Kofi, a university teaching assistant, sent a tiny test message directly to his department's proxy and got an error saying the model was unknown. He was about to ask for a new key.

He doesn't need one. The one-token request to `$ANTHROPIC_BASE_URL/v1/messages` checks an LLM gateway before Claude Code is opened, and two results show that the address and credential are good:

* A response with a `content` field means the gateway is reachable and the credential works.
* An error naming an unknown model also means the URL and credential work, because the gateway authenticated the request before rejecting the model name.

Kofi's test named `claude-sonnet-4-6`, and the gateway accepted his credential and turned down only that name. A rejected credential would have produced `401`.